A screenplay-formatting tool added one global "quicker replies" flag to all of its Claude calls. Afterward, some older model routes began failing, while the Claude Opus 4.6 route kept working without getting any quicker.

The flag is fast mode's `speed: "fast"`, and sending it to a model that doesn't support fast mode returns an error. Claude Opus 4.6 is the single exception. It has no fast mode support, yet a request carrying the `fast-mode-2026-02-01` beta header succeeds, runs at standard speed, and reports `usage.speed` as `"standard"`. On Claude Models on Google Cloud (Anthropic managed), even that exception disappears: the Claude Opus 4.6 request gets a `400` error with the header present.

The fix is to set `speed: "fast"` only for supported models, such as Claude Opus 5.5 on the Claude API, and to read `usage.speed` to confirm the result.